# Choosing a model for your channel's sender list

A channel is an MCP server that pushes messages into a Claude Code session. If you are building one for a chat platform, you need a way to decide which senders get through. The Telegram, Discord and iMessage channels, all included in the channels research preview, show two approaches. On Team and Enterprise plans the organization must enable channels explicitly before any of them work.

**Follow Telegram or Discord when the list has to be built up from approvals.** Both channels check direct messages against an allowlist of senders, and both create the first entries through pairing. The complete pairing flow can be read in either implementation. Look in the `anthropics/claude-plugins-official` repository on GitHub, under `external_plugins/telegram` or `external_plugins/discord`.

**Follow iMessage when the owner's identity can be found locally.** That channel doesn't use pairing to start its list. At startup it reads the user's own addresses from the Messages database and admits them automatically. Anyone else is added by handle.

| Channel | How the list starts |
| :- | :- |
| Telegram | Pairing |
| Discord | Pairing |
| iMessage | The user's own addresses, detected at startup, plus other senders by handle |

**One rule holds whichever model you pick.** The entries must identify people, not places. In a handler whose messages carry both fields, test `message.from.id` and leave `message.chat.id` out of the decision. The two values diverge in group chats, and a room-based gate admits anyone who belongs to an allowlisted group, so each of them could inject text into the session.